A marketing agency runs a separate Slack workspace for each regional office, and each has its own instructions for Claude. A developer is building a review page in Python that displays those instructions side by side, replacing a spreadsheet that people update by copy and paste.

Get Slack Workspace, part of the Claude Tag API (beta, Claude Enterprise organizations only), returns a workspace object with its settings. It takes Claude Tag's `slws_` ID, which he obtains first by filtering List Slack Workspaces with Slack's own ID in `slack_workspace_id`. The Python SDK call looks like this:

```python
import anthropic

client = anthropic.Anthropic()

workspace = client.beta.organization.claude_tag.slack_workspaces.retrieve(
    "slws_011CZkZnWa7xPc3uJfZe5LgT"
)

print(workspace.settings.instructions)
```

The review page repeats the call with each office's `slws_` ID and renders `workspace.settings.instructions` in its own column.